**Estimating a monthly bill for 10 million input and 2 million output tokens**

Ten million input tokens at $10 USD per million plus two million output tokens at $50 USD per million add up to $200 USD. Those are the Claude Mythos 5.1 rates. Priced at $8 USD per million for input and $40 USD per million for output, the same token counts come to $160 USD. The lower pair of rates belongs to Claude Mythos 5.2 (`claude-mythos-5-2`).